# How to request a role's permissions from the Claude API with curl

These steps call the List Compliance Role Permissions endpoint of the Claude API, which returns the permissions belonging to one role in an organization.

**1. Collect the two identifiers.** The URL needs the organization UUID (path parameter `org_uuid`) and the ID of the role (path parameter `role_id`). Both are strings. A role ID is a tagged ID of the form `rbac_role_abc123`. Store them in the shell variables `ORG_UUID` and `ROLE_ID`.

**2. Make the key available.** Put your compliance API key in the variable `ANTHROPIC_COMPLIANCE_API_KEY`.

**3. Send the request.** The method is GET and the path is `/v1/compliance/organizations/{org_uuid}/roles/{role_id}/permissions` on `api.anthropic.com`:

```bash
curl https://api.anthropic.com/v1/compliance/organizations/$ORG_UUID/roles/$ROLE_ID/permissions \
    -H 'anthropic-version: 2026-10-21' \
    -H "Authorization: Bearer $ANTHROPIC_COMPLIANCE_API_KEY"
```

**4. Check the headers.** This command carries the compliance API key as a Bearer token in the `Authorization` header, and it sets `anthropic-version` to `2026-10-21`. The endpoint lists two request headers of its own. One is `anthropic-version`, a string. The other is `x-api-key`, also a string but marked optional, and the command above leaves it out.

The quoting differs between the two `-H` lines for a shell reason. The `Authorization` header sits in double quotes so that the shell substitutes the key for the variable name, while the version header contains no variable and uses single quotes.